Canceling Claude Pro and waiting until the subscription ends is the required sequence for an annual Pro subscriber who wants to buy the Ultra plan with a different billing address. The related account credit for a remaining annual Pro balance requires matching addresses on both subscriptions. With a changed address, the Ultra signup comes after the Pro end date.